**Q: We run a nightly job that sends a pile of documents through the Claude API. Nobody looks at the results until morning. Should I run `/claude-api latency-optimize` on it?**

Probably not. The `latency-optimize` subcommand of the `/claude-api` skill exists to cut the time per completed task, and that matters when someone is waiting for the result. On traffic that nobody waits on, like your overnight job, it is the wrong tool. If you describe this workload to it, the intended response is to say that nobody is waiting and send you elsewhere.

Two things fit your case better: the `cost-optimize` subcommand of the same skill, and Batch Processing on the Claude Platform. Start with `/claude-api cost-optimize` for the nightly job.